Marcus maintains a documentation repository and likes file changes and publishing to be separate actions. Lately, small tweaks to a page Claude Code hosts for him have been arriving bundled into the publish.

Those are one-step updates to a Claude Code artifact (a live web page on claude.ai, available on Pro, Max, Ultra, Team, and Enterprise plans): small changes Claude makes to the artifact's file during a publish instead of through an `Edit` or `Write` call. Marcus can disable them by setting `CLAUDE_CODE_ARTIFACT_PUBLISH_EDITS` to `0`, for example in the `env` block of `~/.claude/settings.json`:

```json
{
  "env": {
    "CLAUDE_CODE_ARTIFACT_PUBLISH_EDITS": "0"
  }
}
```

Saving the file isn't enough. A session that is already running doesn't reread the variable, so Marcus has to quit Claude Code and launch it again before the setting applies.